The Claude in Chrome side panel, which Anthropic turned into a Claude Cowork session on August 12, 2026, brings three practical changes for users of the browser extension. Conversations are saved to the user's history. The user's skills and connectors work in the browser. A task that begins in a tab can be finished in the Claude desktop, web, and mobile apps.